The head of a small research team inside a large Claude Enterprise organization cares about the caps and spending of her own few colleagues, yet her script downloads the whole company and discards almost everything. List Effective Spend Limits, a beta organization endpoint of the Claude API, can narrow the report to chosen members through the optional `user_ids[]` query parameter. Each entry is a tagged user ID, which starts with `user_`, and one request accepts at most 100 entries. The endpoint is for Claude Enterprise organizations only and does not support Claude Console organizations.

```bash
curl -G https://api.anthropic.com/v1/organizations/spend_limits/effective \
    -d 'user_ids[]=user_01WxYzAbCdEfGhJkMnPqRsTu' \
    -H 'anthropic-version: 2026-10-21' \
    -H "Authorization: Bearer $ANTHROPIC_API_KEY"
```